Notion was the customer spotlighted in Anthropic's announcement of prompt caching, the feature that caches frequently used context between API calls. The announcement reported that Notion was adding prompt caching to Claude-powered features of Notion AI, its AI assistant. Co-founder Simon Last said: "We're excited to use prompt caching to make Notion AI faster and cheaper, all while maintaining state-of-the-art quality."